A developer who looks for a place to put `networking` or `packages` on a self-hosted environment in Claude Managed Agents will not find one, because neither setting applies there. The whole `config` value consists of a single key, `type`, set to `self_hosted`. Written out, that is `{"type": "self_hosted"}`. Managed Agents is a beta API, reached with the header `anthropic-beta: managed-agents-2026-04-01`.